**Recording container details after a Skill has run**

An application that logs each Agent Skills call may want to note which code execution container handled it, along with that container's expiry timestamp. The Claude Messages API supplies both pieces in the reply to the call. They appear as `id` and `expires_at` on the response's `container` object, and the `id` is also what a later request passes back to reuse the container. A Python example:

```python
container_info = response.container
print(f"Container {container_info.id} expires at {container_info.expires_at}")
```